A photographer's attorney is ready to demand removal of a copied image and is surprised that Claude begins with questions about her client's own rights.

That is Step 1 of send mode in the takedown skill, part of the ip-legal plugin in Anthropic's claude-for-legal repository. It asks for four things: the work's title or description (software, image, text, video, audio); its US Copyright Office registration number and date, if any; whether it is owned outright or held under an exclusive license with takedown authority; and whether this use, or a broader use that might cover it, was ever licensed.

The skill's reason is §512(f), the DMCA provision that creates liability exposure for senders of takedown notices. It says ownership and authority are the first things §512(f) cases look at, so both should be clearly on the record before drafting.